**What should a circuit breaker around `auth.claude.com` refreshes look like when I have hundreds of linked customers?**

Trip it when a lost network connection, a `5xx` response or a timeout forces you to stop refreshing any customer. In Claude Platform OAuth Linked billing (beta), those failures can mean `auth.claude.com` has a fault, and continuing could cost you more connections.

1. Pause refreshes for all other customers.
2. Refresh a single customer as a test.
3. Resume the rest only once that refresh returns new tokens.

If the test gets `invalid_grant`, pick another customer and test again. After any other result, keep the rest paused and handle that failure by its type, for example waiting out a `429`.